**Q: I'm new to administering Claude for my team. When people run Claude Code through the desktop app, locally or over SSH, how do their claude.ai connectors get in, and what can I use to control them?**

The Claude desktop app supplies them. In its local and SSH sessions, the app delivers connectors (MCP servers added on claude.ai) to Claude Code in-process, rather than Claude Code fetching them.

You have two main controls. One is a `blocked` entry in your organization's per-tool connector controls. The other is the `disableClaudeAiConnectors` setting, which in these sessions takes effect only from managed settings that reach the session and needs Claude Desktop v6.6395.0 or later. Some connectors that Anthropic adds with no sign-in, such as Claude Docs, stay on even then.